Kenji is choosing a login provider for a Model Context Protocol (MCP) server that a logistics team will reach over HTTP. The company's existing provider advertises OpenID Connect discovery, while his checklist says RFC 8414. He is about to hand-write a second metadata file to bridge the gap.

MCP authorization already names both standards. RFC 8414 is Authorization Server Metadata, and OpenID Connect Discovery 1.0 is the alternative to it. The step in question is the one where an MCP client requests metadata from the authorization server, the service that authenticates users and issues tokens, and gets back endpoints and capabilities.

Kenji still has to confirm that the provider meets MCP's other requirements. He should check that its metadata includes `code_challenge_methods_supported`, since some clients refuse to connect without it, and that its `issuer` matches his server's Protected Resource Metadata document.